**Before and after: rewriting the opening request for a Claude Opus 4.8 coding agent**

A developer wants a date-parsing helper replaced. Here are two ways to ask a coding agent that runs on Claude Opus 4.8.

**Before: four turns**

```text
Turn 1: Clean up the date stuff.
Turn 2: I meant the parser in the reports module.
Turn 3: Don't change the function signatures.
Turn 4: Also, no new dependencies.
```

**After: one turn**

```text
Task: replace the hand-written date parser in the reports module with the standard library parser.
Intent: week-boundary dates are parsed wrongly, and the monthly report must show correct totals.
Constraints: keep function signatures unchanged, add no dependencies, and run the existing tests.
```

The first version reveals an ambiguous request gradually. With Claude Opus 4.8, that pattern tends to lower token efficiency and sometimes hurts performance. Turn count matters as well: Claude Opus 4.8 reasons more after user turns, which is the primary reason that multi-turn, synchronous agents tend to use more tokens than single-turn, asynchronous ones.

The second version puts the task, intent and constraints in the first human turn, which is important whenever a product limits how often users interact. It also suits the model. Claude Opus 4.8 is more autonomous than its predecessors, and a clear, accurate description given upfront helps to maximize autonomy and intelligence while minimizing the extra tokens spent after user turns.

A product can encourage the second style. To maximize performance and token efficiency together, run at `xhigh` or `high` effort (the parameter that tunes intelligence against token spend), offer autonomous features such as an auto mode, and require fewer human interactions.